A coding auditor finds a chart with a high A1c lab value and an assessment that says only "type 2 diabetes". The coder billed it as diabetes with hyperglycemia. Was that right? By the `icd10-cm-skill` in Anthropic's Claude for Healthcare plugin, it was not. A complication or subtype must be linked by the clinician, not assembled from data. Lab values, vitals and imaging findings do not by themselves make a complication codable. An elevated A1c does not establish "T2DM with hyperglycemia," and an echo finding does not establish the heart-failure subtype, unless the clinician's own assessment states it. The skill says to code from the assessment wording. If the assessment names the condition without the complication, it is coded unspecified, which for type 2 diabetes with no linked complication is E11.9.